**Bundle Domains in Claude Tag: overrides and default methods**

A Bundle Domain is a rule on a Claude Tag Bundle that allows or blocks requests in the sessions that can use the Bundle. A block is not final, because a Bundle attached closer to the Slack channel can override it. An allow on a named host is narrow by default and covers only `GET`, `HEAD` and `OPTIONS`. It also stops other methods that only the environment allowed. These rules are created through Create Bundle Domain in the beta Claude Tag API.